**I assumed effort only affects how Claude responds, so it can't touch the prompt cache. Right?**

That assumption doesn't hold on the Claude Messages API. The top-level effort setting shapes the rendered prompt, the prompt as the API actually assembles it. Changing the top-level effort in the middle of a conversation can therefore invalidate all or part of the prompt cache, even when your messages are unchanged.

The invalidation is silent, so check `cache_read_input_tokens` in responses after any effort change. If you need to vary effort within a conversation, the per-message form of effort keeps the cache, though only on the models and `thinking` settings that accept it.